**Q: I want a bot to post a status note on a Linear project saying that it's at risk. Which call does that?**

The call is `projectUpdateCreate(input: {projectId, body, health})`. Linear names these status-update posts "project updates", and the linear-api skill reference in Anthropic's claude-tag-plugins repository lists their fields in the Linear GraphQL API as `body`, `health`, `user`, `project` and `createdAt`. The `body` is Markdown, and a project's health values are `onTrack`, `atRisk` and `offTrack`.

To read posts back, query `projectUpdates(filter)` for a list or `projectUpdate(id)` for one. Watch the naming: the query `projectUpdate(id)` returns a status post, while the mutation `projectUpdate(id, input)` edits the project itself.